Unlocking "decades of siloed knowledge for every employee" is the goal that one biopharma company attached to Claude in a testimonial on Anthropic's life sciences page. The company said Claude provides the agentic capabilities, the pace of innovation and the security needed for that. It also ranked AI as its single most powerful opportunity to accelerate its mission for patients. The company making these statements was BMS.